A member of a Claude organization may look for the options to move or close their personal Claude account and find neither the migration choices nor "Close your personal account." One cause is the organization's configuration: turning on HIPAA readiness or customer-managed encryption keys (CMEK) hides these voluntary migration options. In that situation nothing happens to the personal account, which remains unchanged alongside the organization account.